`supplier-quote-request` is a skill in the Claude for Manufacturing plugin, which lives in Anthropic's `claude-plugins-official` GitHub repository. It handles the RFQ (request for quote) in the outbound direction. The skill calls itself "The RFQ pointed the other way": rather than a customer asking the plant to quote a job, the plant asks its suppliers to quote.